Before letting advisors run portfolio reviews with Claude, a firm's technology administrator asks what the workflow can change in the firm's connected systems. For the portfolio-rebalance-review skill in Anthropic's Claude for Financial Advisors plugin, the list has two items.

The only writes the skill is meant to make are the saved portfolios that its analytics read. One is the current book, meaning the client's holdings today. The other is the proposed book, saved when the advisor asks to compare current against proposed. Each save happens only with the advisor's agreement.

The skill also states what it leaves alone: it saves no proposals or models to the analytics platform, and it makes no change to the platform's advisory-fee preference. The administrator should note that the plugin has no tool that deletes a saved portfolio, so the skill tells Claude to name each one so the advisor can find it later.